Lucía builds tooling for a chain of hotels. One of her Terraform lookups only needs details about a stored document, such as where it lives and how big it is, and she would like to skip pulling down the text.

The `view` argument of the `anthropic_beta_memory` data source, part of the Anthropic Terraform provider (public beta), decides this. It accepts "basic" or "full" and controls whether a `memory` or `memory_version` in the response includes its `content`. The default depends on the operation: `full` on retrieve, and `basic` on list, create and update. With `full`, list operations return at most 20 items per page. Since retrieval defaults to `full`, Lucía sets `basic` explicitly.

```hcl
data "anthropic_beta_memory" "checkin_notes" {
  memory_store_id = "memstore_..."
  memory_id       = "mem_..."
  view            = "basic"
}
```